**Decision Guide: Ramp Rate or the AI Index in Ramp Data?**

Claude users who add the Ramp Data plugin from the Claude marketplace get access to corporate spend data through the Ramp Data MCP, an integration that offers its data as named tools. Ramp Data includes two parts, and the subject of a question indicates which part is relevant. The matches below rest on the tool names and on the plugin listing's description of each part.

**Is the question about how businesses are spending on AI?** That is the subject of the AI Index. Its tools are:

- `ai_index_get_adoption`
- `ai_index_get_adoption_by_sector`
- `ai_index_get_adoption_by_size`

A question that mentions sectors points to the second name, and one that mentions size points to the third. The first name carries no such qualifier.

**Is the question about vendor adoption, pricing, or switching trends?** Those three topics belong to Ramp Rate. When the starting point is a category of vendors, the tools with category names are the relevant ones:

- `ramp_rate_list_categories`
- `ramp_rate_get_category_summary`
- `ramp_rate_get_category_vendors`

Their names refer to a list of categories, a summary of a category, and the vendors of a category.

**Who asks these questions?** According to the plugin's listing, Ramp Data's users are founders, procurement leads, researchers, investors, and policy analysts. As an illustration, a procurement lead asking which vendors appear in a category would be asking a Ramp Rate question, and a policy analyst asking about AI adoption by sector would be asking an AI Index question.